"This is a TypeScript project, so TypeScript examples only." Leila opens every Claude Code session on her wedding-seating planner with that line, afraid of getting Python snippets for her Claude integration.

She can drop the habit. The `claude-api` skill, the Agent Skill in Claude Code that gives Claude reference material for the Claude API, works out the language by examining project files. A `tsconfig.json` points to TypeScript, a `requirements.txt` to Python and a `go.mod` to Go. The skill then loads the documentation that matches, and Leila's repository already contains `tsconfig.json`.

One case does need her input. If she later adds a Python service for optimizing table layouts, the project will use more than one language, and Claude will ask which one applies.